**Keep the return value of the upload**

The object that comes back from a Claude Files API upload is what connects the stored file to a later Messages API request, so Ruby code should hold on to it. Its `id` is the value that a content block needs. The block's `source` declares `type: "file"` and receives that ID under the key `file_id`. This applies to the Anthropic Ruby SDK from 1.64.0, where `client.files.upload` runs with no beta header.

```ruby
file = client.files.upload(
  file: Anthropic::FilePart.new("Q3 goals: hire two engineers.", filename: "goals.txt", content_type: "text/plain")
)

source = { type: "file", file_id: file.id }
```